**Q: The embeddings tool search notebook is all weather and stock prices. Is it just a toy, or could I use the idea for our internal services and database calls?**

The pattern is meant for that kind of use. Semantic tool search, where Claude gets one `tool_search` tool that finds relevant tools through embeddings, can be applied to domain-specific tool libraries: internal APIs, database operations, internal systems and third-party integrations. The Claude Cookbook recipe "Tool search with embeddings" states that the pattern is used in production by teams managing large tool ecosystems where context efficiency is critical. Its Weather and Finance tools are a small demonstration set chosen for clarity, and applying the approach to your own domain is one of the Python recipe's stated learning goals.